**I assume that with the testdino-releases skill, Claude has to call `health` before every single release request. Is that right?**

Not quite, because the step is conditional. The `testdino-releases` skill, part of the TestDino plugin, lays out a preferred flow whose first step reads: "Call `health` if `projectId` is not known." The `projectId` identifies the TestDino project whose releases you are working with, and according to the TestDino plugins README, a `health` call returns your identity, connector scope, and the `projectId` values you can use in follow-up prompts. When the `projectId` is already known, the skill does not ask for `health`, and Claude can move on to the release tools such as `list_releases` or `get_release`.